`message_delta` is where the `stop_reason` of a basic Claude Messages API text stream appears, along with `usage.output_tokens`:

```sse
event: message_delta
data: {"type": "message_delta", "delta": {"stop_reason": "end_turn", "stop_sequence":null}, "usage": {"output_tokens": 15}}
```

Token counts in this event are cumulative. Earlier in the stream, `message_start` holds a message with empty `content`, `"stop_reason": null` and initial `usage` values for `input_tokens` and `output_tokens`. The `content_block_start` event then opens a text block with `"text": ""`.